An organization owner, working in claude.ai, is the one who chooses a restricted runner pool for a channel or workspace, and who switches it away from one. The Claude Tag API won't do either. Setting `settings.environment_id` to a restricted pool is refused, and so is a value that would take a channel or workspace off the restricted pool it runs on. In this beta for Claude Enterprise organizations only, both attempts return status `400` with the code `runner_pool_restricted`.